A credit analyst at a lender is handed a borrower's projections and needs a quick way to tell whether the sheets actually agree with one another. Which numbers should match?

Anthropic's 3-statement-model skill, in the anthropics/financial-services repository, relies on two integrity checks that span the statements.

The first is the balance check. Once the Balance Sheet is built, Claude shows the user that Assets = Liabilities + Equity for every period, and waits for confirmation before moving to the Cash Flow Statement.

The second is the cash tie-out. After the Cash Flow Statement is built, Claude shows that ending cash on that statement equals the cash on the Balance Sheet, and confirms with the user before finalizing the model.

For the analyst, then, the pairs to compare are total assets against liabilities plus equity, and cash flow ending cash against balance sheet cash.